**`wait` as the only call in a response (Claude async tools)**

`wait`, declared with the type `wait_20261101`, lets Claude wait for async tool calls that run in the background. When it is the only tool called in a Messages API response, the loop's action depends on whether work is in progress. With a call running, the loop holds the wait call, leaving it unanswered until a running call finishes or the time limit passes. It then answers the wait call and puts the late results in that same message. With no call running, the loop answers at once.